**`/api/v1/provisioning/alert-rules` (Grafana HTTP API)**

This path gives full create, read, update and delete access to the definitions of Grafana-managed alert rules, according to the endpoint reference in the grafana-api skill of Anthropic's `grafana` plugin (repository `anthropics/claude-tag-plugins`). A `GET` on the collection returns all rules and a `POST` creates one. Adding a rule's `{uid}` targets a single rule. The responses hold definitions only and do not include live alert state.

```
GET    /api/v1/provisioning/alert-rules
POST   /api/v1/provisioning/alert-rules
GET    /api/v1/provisioning/alert-rules/{uid}
PUT    /api/v1/provisioning/alert-rules/{uid}
DELETE /api/v1/provisioning/alert-rules/{uid}
```